**Q: Do I need to point Claude at my working folder again in each new conversation of a Cowork project?**

You don't. A Claude Cowork project has a part called context, which consists of one or more folders or links that Claude should work from. Every conversation in that project has access to them. You aren't limited to a single folder, either, and links count as context alongside folders. For a client project, for instance, you could add the folder holding meeting notes and deliverables, and each meeting prep or follow-up conversation you start inside the project can draw on those materials.